**Decision guide: is this Canva batch ready for the owner?**

These questions follow the gotchas file for social-content-engine, a skill in Anthropic's small-business plugin (repository anthropics/knowledge-work-plugins). They apply after Claude has run Canva autofill jobs, which fill a template's fields to produce designs.

**The job returned `status: success`. Can the design be shown?**
Not yet. The file warns that success means only that Canva accepted the request and produced a design. If an `asset_id`, the identifier of an uploaded image, was empty, stale or wrong-typed, the status is still `status: success` and the design carries default placeholder graphics. This reasoning is the file's bad example:

```
Job status: success ✓
result.design.id: present ✓
→ Present to owner
```

**What check comes next?**
Claude is told to export each design to a permanent PNG, using `POST /exports` or the `export-design` MCP tool, and then look at it.

**What should the PNG contain?**
It should show real assets. Canva's default landscape, gray rectangles and lorem-ipsum text all fail the check. A design reaches the owner only once visual verification passes.

**One design in the batch is broken. What now?**
Whether the cause is a job error, an expired preview URL or a rendered placeholder, Claude regenerates that design alone with the correct `asset_id`, then re-exports and re-verifies it. The batch is held until every design has a permanent, verified preview.

**The second attempt failed as well. What then?**
The decision passes to the owner. Claude asks whether to skip the design, swap the template or try a different photo.